Several changes to an open PDF can travel in a single call and execute one after another, with a captured image at the end to check the outcome by eye. In Anthropic's pdf-viewer plugin, the view-pdf skill asks Claude to work this way: place the actions in the `commands` array and make `get_screenshot` the last one. The tool that receives the batch, together with the viewer's `viewUUID`, is `interact`.